**New to this API. Trimming a Bundle's repository list worked, then adding a repository gave me a 403 that mentions "remote sessions." How are those related?**

That pattern matches a Claude organization that is not enabled to run Claude's sessions in the cloud. For such an organization, the Claude Tag API (beta, for Claude Enterprise organizations only) can answer a request that adds to a Bundle with `403` `remote_sessions_not_enabled`. Requests that only remove are allowed, which explains why your first call went through.

The same error can meet an attempt to add a plugin, credential, or domain entry, or to restore something that you removed earlier. Ask your Anthropic account team what your organization can change before you remove anything else.